A help desk lead, Hannah, is writing a checklist for staff who swap accounts on loaner laptops. She needs to list exactly what they will lose from Claude in their mail app.

At a sign-out or an account switch, Claude for M365 deletes this Claude for Outlook data from the storage it is using:

- Saved Outlook conversations and their attachments.
- The writing style guide, scratchpad, saved edits to drafts, and draft preferences in the `claude-mail-style` store.
- The text in the Writing style field, and the text that Claude added to the Outlook Instructions field.
- Everything in `claude-office-snipped-results`, a store for content Claude moved out of its working context, except the time of that deletion.

None of it can be recovered. Hannah can also note that Excel, PowerPoint, and Word conversations and memory notes are kept.